A workplace analyst at an insurance firm is assembling a dashboard for one boardroom. She wants the hardware list, the sensor readings and a link to the virtual controller. The boardroom has also been reassigned to a different place in the company's records, and Zoom must reflect that.

Four per-room endpoints in the Zoom Rooms API cover these needs. The Rooms inventory in the Zoom plugin for Claude (`anthropics/knowledge-work-plugins`) gives them relative to `https://api.zoom.us/v2`:

```
GET /rooms/{roomId}/devices              listZRDevices
PUT /rooms/{roomId}/location             changeZRLocation
GET /rooms/{roomId}/sensor_data          getZRSensorData
GET /rooms/{roomId}/virtual_controller   getWebzrcUrl
```

`listZRDevices` lists the room's devices, `getZRSensorData` gets its sensor data, and `getWebzrcUrl` gets the Zoom Rooms virtual controller URL. Changing the room's location is the one write, and it uses `PUT`, not `PATCH`. Scopes are set per operation and should be confirmed on the Zoom API Hub.